The platform engineer at a ski resort has written a small script that uploads a dummy trail map after every deployment, just to learn whether the snow-report agent's storage is reachable. The script duplicates something that self-hosted Claude Managed Agents already does. Once the Files API (in preview) has a file store, meaning the bucket or directory that holds file contents, each server tests that store as it starts by writing an object, reading it back and deleting it. The outcome goes to the server log as one of two lines:

```text
the file store works: the server wrote, read and deleted an object
the file store failed its check
```

The first line means that the store is ready. The second means that it is broken, and the `error` field on that same line names the cause, so the engineer should read that field first.